# Timeline: the 30-minute StockPilot build

The hands-on part of Anthropic's StockPilot workshop (Code with Claude 2026), in which an overgrown inventory agent is decomposed on Claude Managed Agents, lasts 30 minutes and has three cycles of observe → diagnose → decide → verify. The TODO comments in `agents/starter/agent.py` pose questions, and each tool gets a verdict of keep, code-exec, skill or delete.

**In every cycle**, participants edit `agent.py`, redeploy (about 15 seconds), run the evals both before editing and after, and read the new session in the Console.

```bash
uv run deploy starter
uv run evals --agent starter --task <subset>
```

Baselines for the slow tasks F1 and R9 come ready in `evals/baseline_starter.json`.

**Cycle 1: the prompt.** Find policy that appears both in `LEGACY_PROMPT` and in `notify-templates/SKILL.md`. Switch to `SHORT_PROMPT` and enable the `notify-templates` and `weekly-report` skills. Verify with `--task F3` (batch low-stock alerts). R9, the weekly report, flips as well, but the workshop says to skip it because it takes about 8 minutes.

**Cycle 2: the tools.** Run F1, the daily low-stock sweep, which takes 5+ minutes, and count the tool calls in its transcript by name. Drop the data-dump tools so that the agent uses Bash over the CSVs. Verify with `--task F1`.

**Cycle 3: the forecast.** Run F2, the promo reorder with forecast, and trace where the confidence number gets lost. Enable the `forecasting` skill, drop `forecast_demand`, and decide how, or whether, a second agent gets involved. Verify with `--task F2,R7`.

The workshop presents this sequence as one possible decomposition and encourages trying others.